**Hold then move, move now, or recover?**

A check has found the Agent Sandbox `v1alpha1` API under your self-hosted Claude Managed Agents install, and three responses are possible. Recovering the cluster, without beginning with the move, applies once Google Kubernetes Engine has dropped `v1alpha1` and sandboxes no longer start, which is 1.37.2-gke.1325000 onward. Holding upgrades and moving to `v1beta1` right away applies while both APIs are served and unmoved sandboxes can break: 1.36.3-gke.1767000 or later, but earlier than 1.37.2-gke.1325000. Holding upgrades and then moving is the path for any version before 1.36.3-gke.1767000.